The approval page for signing in with Claude, a beta feature, does not ask the person to select an organization when the request omits `connection_type` and stays within the sign-in scopes (`openid`, `email`, `profile`, `offline_access`). All requests outside those conditions, including Linked billing requests, require one of the person's Claude organizations. A developer who wants only members of their own organization to sign in can still restrict access with the app's **Who can link** setting.